**Where a Claude Enterprise artifact stops being BAA-eligible**

A published artifact page sits outside Anthropic's Business Associate Agreement (BAA), and so does an artifact in Claude Code (local mode) or Cowork (local mode). Members of a Claude Enterprise organization may still be able to reach these, but reachability does not bring coverage. After the Primary Owner has enabled HIPAA compliance and accepted the BAA, the one form of artifact that is eligible is the chat feature, "Artifacts (in chat)".